**What does a `stopped` result mean for a workflow run?**

*I see `{"type": "stopped"}` on a Managed Agents run. Can I log that as "cancelled by agent"?*

That label would sometimes be wrong. In Claude Managed Agents (beta), a workflow run is one execution of a program the agent wrote to run many agents, and its `workflow_run.status_ended` event carries a `result`. A result of `{"type": "stopped"}` means the agent stopped the run or the session was archived, and the event doesn't say which one happened.

Those two also shouldn't be treated as the only possible causes. Log the outcome simply as stopped, and avoid code that infers one specific cause from this value alone.